Desktop Extensions, the `.dxt` and `.mcpb` packages, stopped loading by default in third-party (3P) Claude Desktop deployments on 2026-07-07. They had previously loaded without any setting, with just the install UI blocked, so v1.19367.0 marked the change as breaking. To have them load, an administrator edits managed configuration and assigns `true` to `isDesktopExtensionEnabled`.